**Activity signals in the Common Room plugin's Contact Signals guide**

Anthropic's knowledge-work-plugins GitHub repository includes a partner-built Common Room plugin, which connects Claude to Common Room's MCP server for sales-rep workflows such as account research and call prep. Its contact-research skill carries a reference file titled "Contact Signals — Interpretation Guide." The guide sorts contact signals into three types: activity, relationship, and job/professional. It also covers Spark persona classification and conversation starters.

Activity signals are individual things that a contact does, and the guide assigns a reading to each of seven.

An email open or reply means that the contact is actively aware of the seller's organization, and a reply shows higher intent. An attended meeting means that a relationship has been established; the guide says to note the meeting type, such as a demo or a QBR (quarterly business review).

Two signals are singled out for engagement. A community post or reply indicates that the contact has a question, problem or idea, and the guide rates it a high engagement signal. Registering for or attending an event is a strong signal of both engagement and intent.

An opened support ticket points in a different direction. The contact is experiencing friction, which the guide calls an "empathy opportunity."

The remaining two signals each come with something to look up. A visit to a documentation page shows that the contact is researching a specific area, so the guide says to note which pages were visited. A product login marks an active user, and the guide says to check the frequency and recency of those logins.